Mid-conversation system messages are a request-shape capability of the Claude Messages API: the developer uses them by including a `role: "system"` entry in the `messages` array of a request. Such messages travel through the standard inference path. Once the response has been returned, nothing is stored server-side. The feature is eligible for zero data retention, with restrictions applying to Covered Models.